A Ruby developer at a garden-center chain maintains a plant-care question box powered by the Claude API. The calls are already traced with OpenTelemetry, and a ticket now tells her to switch the content mode to `content`. Her first draft reads `open_telemetry: {content_mode: "content"}`, and she wants to check the shape before merging.

In the Anthropic Ruby SDK, the OpenTelemetry content mode is a trace setting, written as a Ruby symbol and nested one level deeper, under the `traces:` key of the client's `open_telemetry:` option. Her draft needs two edits: wrap the setting in `traces: {...}` and write the value as `:content`.

```ruby
client = Anthropic::Client.new(
  open_telemetry: {
    tracer_provider: OpenTelemetry.tracer_provider,
    traces: {content_mode: :content}
  }
)
```

The `tracer_provider:` key sits beside `traces:` at the top level of the hash, while `content_mode:` sits inside it.